Earlier copies of a turn-scoped system message must stay in the history unchanged. In the Claude API, such a message is a `role: "system"` entry with `clear_at: "next_user_message"` (beta, header `mid-conversation-system-clear-at-2026-08-21`). A Claude Fable 5.1 loop that repeats one, for example the reminder to request independent tool calls together, appends a fresh copy on each turn. Deleting or rewriting an older copy counts as editing an earlier turn, and that edit invalidates the thinking blocks that came after it.